**`name` and `input`: what a computer use handler receives**

`name` on a computer use `tool_use` block identifies the member action, and `input` holds that action's arguments. An implementation of Claude Platform's `computer_toolset_20260801` needs one handler function per action type that Claude might request, with `name` selecting the function and `input` feeding it. In this Python example, `capture_screenshot`, `click` and `type_text` are functions you write for three of the 17 members:

```python
def handle_computer_action(name, tool_input):
    match name:
        case "screenshot":
            return capture_screenshot()
        case "left_click":
            return click(tool_input.get("coordinate"))
        case "type":
            return type_text(tool_input["text"])
    raise ValueError(f"Unknown or unimplemented member: {name}")
```